Back from a trade fair, Sergei has a photo of his taxi receipt and an online expense claim waiting to be filled in. He has Claude completing the text fields, and he expects to attach the picture himself afterward.

That last step can be delegated too. Claude in Chrome, the extension that lets Claude read, click, and navigate websites in Google Chrome, supports image uploads: you give Claude an image and tell it where to upload it. Sergei hands over the receipt photo in the chat and says that it belongs on the expense report. The same approach works for a form attachment or a picture upload on another site. The extension is available on paid plans only, and because Claude acts directly on websites for him, its use still carries risk even with safety classifiers in place.